**How to start a policy-starter run**

The policy-starter skill, in the ai-governance-legal plugin of Anthropic's claude-for-legal repository, drafts an AI usage policy for attorney review.

**1. Have a populated practice profile.** The skill tells Claude always to read the team's profile before drafting, at `~/.claude/plugins/config/claude-for-legal/ai-governance-legal/CLAUDE.md`. When that file is unpopulated, Claude is to stop and send you to `/ai-governance-legal:cold-start-interview`.

**2. Invoke the skill.** The command works alone or with a scope hint such as 'firm-wide', 'legal team only' or 'update existing':

```
/ai-governance-legal:policy-starter
/ai-governance-legal:policy-starter "we need an AI policy for our 30-lawyer firm"
```

It is also meant for plain requests like "draft an AI policy", "we need an AI policy", "build an AI usage policy" or "our firm needs a GenAI policy".

**3. Name the matter, if you are asked.** Matter workspaces keep context and outputs in a separate folder per matter. They are disabled by default for in-house users, and the skill then uses practice-level context. With workspaces enabled and no active matter, Claude is told to ask you to run `/ai-governance-legal:matter-workspace switch <slug>` or to say `practice-level`. Outputs for a matter go to that matter's folder, and another matter's files are never to be read unless `Cross-matter context` is `on`.

**4. Expect a fixed sequence.** After the profile is read, the skill calls for a scope interview, then a web search for current model policies and guidance, then drafting of the sections you selected. The draft package comes next, and the run closes with a next-steps decision tree.